**The Claude Managed Agents session event stream**

`/v1/sessions/$SESSION_ID/events/stream` is the SSE (server-sent events) stream for watching a Claude Managed Agents run. It must be opened before events are sent, because only events that occur after it opens are delivered. The request uses `accept: text/event-stream`, and curl's `-N` avoids buffering. `$BASE` is `https://api.anthropic.com/v1`; `H` holds the API headers.

```bash
curl -sS -N --fail-with-body "$BASE/sessions/$SESSION_ID/events/stream" "${H[@]}" -H "accept: text/event-stream"
```

Alternatives are polling `GET /v1/sessions/$SESSION_ID` for `status`, `usage` and `outcome_evaluations[]`, or reading the filterable history at `/events?types[]=agent.tool_use`.